Approving a plan and approving an image are two separate consents in a paid video pipeline. If a user reads a plan and answers "go", "proceed" or "yapalım", they have agreed to have the reference edit generated, but they have not yet seen the picture that results. The QuickDesign skill in anthropics/claude-plugins-community therefore instructs Claude not to treat that answer as sign-off on the reference image produced by the banana edit, its name for a Nano Banana image edit that feeds Seedance.